**`error.details.error_code` on Approve Connector Request**

`error.details.error_code` is the field in the response body that holds the specific error code when the Admin API's Approve Connector Request endpoint (`POST /v1/organizations/connector_requests/{directory_connector_id}/approve`) fails. Its values include `connector_request_denied`, `connector_unavailable` and `block_not_removed`. The endpoint can also return the general HTTP errors that any method can return. It belongs to the Connectors API, which is in beta and open only to Claude Enterprise organizations. Claude Platform (Claude Console) organizations and organizations with HIPAA readiness enabled cannot use it.